**A TRES position can list the same token twice. How does the balance validation skill deal with that?**

It sums them. In the TRES Finance plugin for Claude Code, `tres-asset-balance-validation` takes each position from the `getStatelessWalletsPositions` query and aggregates its `children` by symbol. Duplicates occur when a position has, for example, supply plus unclaimed rewards in QuickSwap or Uniswap V4. String amounts are converted with `float()` first:

```python
def aggregate_children(children):
    agg = {}
    for c in children:
        sym = c['symbol']
        amt = float(c['amount']) if isinstance(c['amount'], str) else c['amount']
        if sym not in agg:
            agg[sym] = {'amount': 0, 'assetIdentifier': c.get('assetIdentifier', '')}
        agg[sym]['amount'] += amt
    return agg
```

The skill then uses the position's `displayName` to identify the protocol and the token composition.